Kwame's provisioning job ran twice after a retry, and the second run stopped with a 409 error at the step that grants his deploy pipeline Claude API access. He was also about to label the next entry "Prod Deploy (EU)".

Both matters concern the `name` parameter of the beta Create Federation Rule endpoint, `POST /v1/organizations/federation_rules`. A federation rule's `name` must be unique within the organization, and a duplicate returns 409. His error means a rule with that name already exists, most likely from the first run. The name is also a slug: lowercase letters, digits and hyphens only, from 1 to 255 characters. His planned label has capitals, spaces and parentheses, so he rewrites it and moves the readable wording into the optional free-text `description`:

```json
"name": "prod-deploy-eu",
"description": "Prod Deploy (EU)"
```